# Questions and answers: is `/goal` right for a long Claude Code task?

**What kind of job calls for `/goal`?**
It fits sizable work with a finish line that can be verified. An API migration is done when every call site compiles and tests pass. A design doc is implemented when all its acceptance criteria hold. A file split is complete when each new module is under a size budget. A labeled issue backlog is handled when the queue is empty.

**Auto mode is already on. Why add a goal?**
Auto mode approves tool calls within one turn and doesn't begin another, so Claude stops when it considers the work done. `/goal` brings in a separate evaluator that checks your condition after every turn, which puts the completion decision with a fresh model. Used together, auto mode takes away the per-tool prompts and `/goal` takes away the per-turn prompts.

**How does it differ from `/loop` and Stop hooks?**
All three keep the current session running, and they differ in what starts the next turn. `/loop` waits for a time interval and continues until you stop it or the loop ends on its own. A Stop hook acts when the previous turn finishes, and your own script or prompt decides when to stop. `/goal` also proceeds when the previous turn finishes, and in an interactive session it proceeds when an idle check-in or automatic retry comes due.

**Can the run be capped?**
Yes. Write a turn or time clause into the condition:

```text
/goal all tests in test/auth pass and the lint step is clean, or stop after 20 turns
```

**How much detail can the condition hold?**
The limit is 4,000 characters.